`quora-ads-contextual-targeting` is a skill included in the Quora Ads Optimizer plugin by Automations.app, listed in the Claude marketplace. It helps with the choice among three Quora options: Question Targeting, Topic Targeting and Keyword Targeting. A second part of its role is to separate contextual reach from interest and history.